Only a quality owner's confirmation lets the chain move on to step 4, where records are read together on one timeline. The owner checks four items while the nonconformance report (NCR) is still a draft: the finding, the cited requirement, the suspect scope and the containment plan. Supplying a missing citation fixes one reason the NCR might not be ready, yet it does not unblock anything. This checkpoint, which falls after step 2 and is stated openly as a pause, is Gate 1 of Claude for Manufacturing's `inspection-to-capa` skill.